# Post-incident review: a proxy rule that silenced Claude API traces

**Background.** The Claude API exports OpenTelemetry spans to a *destination*, which is an OTLP endpoint plus the credentials for it. Ours points at a reverse proxy in front of a collector.

**Trigger.** A proxy change began redirecting the OTLP path to a new hostname. The Claude API disables a destination automatically in two cases: the endpoint sends a `3xx` redirect, or every delivery fails for 24 hours. We hit the first.

**Detection.** An organization admin learned of it by email. Admins can be notified when the API disables a destination or its deliveries keep failing, and also when someone adds a destination or changes where or what it sends. In the Claude Console, the **Delivery** column read **Disabled**, meaning that the destination receives no spans, and hovering over the word gave the reason.

**Recovery.**

1. We removed the redirect rule.
2. On platform.claude.com/settings/opentelemetry, with the **Workspace** filter on **All**, we clicked the destination.
3. **Send test** confirmed the fix, and we clicked **Enable**.

Export restarts within about a minute of enabling. The column briefly showed **Failing** with the old error, which is expected until the next delivery takes place. It then changed to **Healthy**, the state that reports a successful last delivery. Any state in that column can be up to a minute behind.

**Impact.** The traces for the outage window are permanently missing from this destination. The API drops a disabled destination's spans and doesn't send them once it is enabled again.